In the Claude Console's creation form, the developer of a single-page flashcard app sees browsers listed under **Public client** and is about to pick it. Her app is JavaScript running in the visitor's browser, with no server behind it, so the label seems to match. For signing in with Claude, a beta feature, it's the wrong choice. The token endpoint doesn't support CORS, the mechanism that lets a web page's scripts call another origin, so her page can't handle that request on its own. She needs to add a back end, a server that she runs, and choose a confidential client despite the Console's listing. That back end authenticates the app with either a client secret created in the Console or a client assertion (`private_key_jwt`), a signed JWT from an identity provider.